To look up the yields and terms of OKX's Dual Investment structured products, or of its earn offerings (flexible savings, on-chain staking and lending), a Claude user can add a plugin that reads this information from the exchange. That read-only connector is listed in the Claude marketplace under the name OKX-Global-ATK-Simple.